An engineering lead named Adaeze runs a coding assistant over her company's repositories. Too many questions come back without the right file, and she wants to know which retrieval setup misses least.

The Claude Cookbook guide "Enhancing RAG with contextual retrieval" (September 13, 2024) compared several approaches on 248 queries over 9 codebases. It measured Pass@k, which checks whether the correct chunk appears among the first k retrieved. The winner combined contextual embeddings (context added to each chunk before embedding) with reranking by Cohere's `rerank-english-v3.0`. That pipeline scored 92.15% Pass@5, 95.26% Pass@10 and 97.45% Pass@20. At Pass@10, the failure rate dropped from 12.85% for baseline RAG to 4.74%.

To follow it, Adaeze retrieves ten times the chunks she needs from a contextual vector database and keeps the reranker's top k. The reranking stage adds 100-200 ms and about $0.002 per query.